Monthly API credits claimed on a Claude Max or Ultra plan stop arriving once the personal account migrates to an organization. With a move to a Team organization, the link between the Max or Ultra plan and the Console organization ends; a Team Owner or Primary Owner can claim the team's credits after the Team plan has been active for seven days. With a move to Enterprise, credits already held remain usable until they expire, but Enterprise plans don't qualify for monthly API credits.